Marcus is setting up Claude in Slack for a small game studio when a screen asks him to link GitHub. He is an Owner of the Claude organization, but the only person who owns the studio's GitHub organization is on a flight.

He doesn't have to wait. This screen is Step 2 of setup for Claude Tag (Claude in a team's Slack channels, on Team and Enterprise plans), called Connect GitHub. It appears when the GitHub organization doesn't yet have the Claude GitHub App, and an owner of the GitHub organization is the one who installs the app there.

Marcus can skip Connect GitHub and continue with setup. Once his colleague lands, the app can be installed and repositories granted later, on the Claude Tag admin page under claude.ai's Organization settings › Products › Claude Tag.